**Q: We're moving some queries from a provisioned Redshift cluster to Serverless. I can keep `DbUser` in my Data API requests and just swap in the workgroup name, right?**

That won't work. In the Amazon Redshift Data API, `DbUser` obtains temporary credentials via `GetClusterCredentials`, and it is for provisioned clusters only. The redshift-api skill in Anthropic's claude-tag-plugins repository notes that sending a `DbUser` together with a `WorkgroupName` (the Serverless target) returns `ValidationException`. You get the same error if you pass both `ClusterIdentifier` (the provisioned target) and `WorkgroupName`, so remove the cluster field too. The credential field that works with either target is `SecretArn`, which names a Secrets Manager secret holding `{username,password}`.